`run_tool(tool_name, tool_input)` is the Python routing function in Claude Academy's "Claude with Amazon Bedrock" course. It compares the tool name in `if`/`elif` branches, calls the matching function with the input unpacked as keyword arguments, and returns the result. An unrecognized name raises an exception.

```python
def run_tool(tool_name, tool_input):
    if tool_name == "get_current_datetime":
        return get_current_datetime(**tool_input)
    elif tool_name == "set_reminder":
        return set_reminder(**tool_input)
    elif tool_name == "add_duration_to_datetime":
        return add_duration_to_datetime(**tool_input)
    else:
        raise Exception(f"Unknown tool name: {tool_name}")
```